**Help desk thread: "The form errors when I click Send request"**

**Tomoko (application team):** I'm signed in to the Claude Console as Admin for our Claude Platform on AWS organization. **Request higher limits** shows up on the **Rate limits** page, but sending fails.

**Dele (cloud platform team):** That form goes through the AWS gateway, so IAM is checked as well as your Console role. A visible button means you hold `aws-external-anthropic:ListAccountRateLimitIncreaseRequests`; otherwise the page would say **Contact sales** and report nothing. Sending needs `aws-external-anthropic:CreateAccountRateLimitIncreaseRequest`.

**Tomoko:** My role has a `Create*` wildcard.

**Dele:** It does, but on workspace ARNs such as `arn:aws:aws-external-anthropic:us-west-2:123456789012:workspace/wrkspc_01AbCdEf23GhIj`. These two actions are account-scoped, and a workspace statement never grants them, whatever `List*` or `Create*` wildcard it has. I'll add the action in a statement with `"Resource": "*"`.

**Tomoko:** Would a managed policy do?

**Dele:** `AnthropicFullAccess` includes both. With any other policy, AWS managed ones included, we'd have to open the document and find a `"Resource": "*"` statement allowing each action.

**Tomoko:** Could anything else cause this error?

**Dele:** Organizations with HIPAA readiness enabled, a Zero Data Retention arrangement, or customer-managed encryption keys turned on are blocked from the form even with both actions. We have none of those. They send the same information to their Anthropic account representative or support.claude.com, which any organization may do.

**Tomoko:** I had entered yesterday's token total.

**Dele:** Replace it. **Peak tokens per minute** wants your peak **Input** and **Output**, not daily sums. Drop cache-read tokens from **Input**, since for most models they don't count toward input-token limits. The numbers apply to every model you picked, so list exceptions in the use-case field.